**Workspace trust outside a git repository (Claude Code)**

Workspace trust outside a repository is keyed on the directory where you started Claude Code. It applies when you run `claude` in any subdirectory, apart from a nested git repository such as a clone. In an interactive terminal session, each covered subdirectory counts as a folder whose parent you trusted. That trust doesn't extend to the allow rules or additional directories in the subdirectory's `.claude/settings.json`.